**Q: Odd one. We never set a Code retention period in Claude Desktop on 3P, yet a colleague's older Code conversations vanished. I thought nothing gets deleted unless we configure it?**

Leaving `codeSessionRetentionDays` unset only means that Claude Desktop itself deletes none. Claude Code has its own setting, `cleanupPeriodDays`, which can delete conversations even when `codeSessionRetentionDays` is unset. It can also delete them sooner than the period when that key is set.

There are two places to check. The first is Claude Code's managed settings, where `cleanupPeriodDays` can cause the earlier deletion. The second is the user's own Claude Code settings, where a value under 2 can do the same. Review both whenever you choose a Code retention period for Claude Desktop on 3P.